To grant a Claude Enterprise responder the access carried by a pre-provisioned group's custom role, a Python script needs two identifiers: the RBAC group's ID and the member's user ID. It passes them to the `members.add` method under `client.beta.organization.rbac_groups`. The same pair comes back on the returned object, and both values are needed again to remove the member with `DELETE /v1/organizations/rbac_groups/{rbac_group_id}/members/{user_id}`.

```python
client = anthropic.Anthropic()

added = client.beta.organization.rbac_groups.members.add(
    "rbac_group_01UvWxYzAbCdEfGhIjKlMn", user_id="user_01AbCdEfGh"
)
print(added.user_id, added.rbac_group_id)
```